Claude Models on Google Cloud (Anthropic managed) supports fast mode, the faster inference configuration, in two APIs. In the Messages API, fast mode is available for Claude Fable 5.2, Claude Mythos 5.2, Claude Opus 5.6 and Claude Opus 5.5. In Managed Agents, it is available for Claude Opus 5.6 and Claude Opus 5.5. All of these entries carry the status available, with none in research preview.